An administrator at a construction-estimating firm sees that a security sign-off in the firm's Claude organization ended without anyone clearing it. She assumes it expired and plans to push the date out.

In the Compliance API Activity Feed, this Security posture change has the action `lapsed`. It means the control's check result or its current value differs from the one the attestation was saved on. It does not mean that an end date (`review_date`) passed. The right response is to review the control that the activity names.

A security information and event management (SIEM) rule, shown as pseudocode, can prompt that review:

```sql
type == "org_security_control_attestation_updated"
AND action == "lapsed"
```

A `lapsed` activity can come late, so the rule runs over activities stored since its last completed run, regardless of `created_at`.